**`BetaRefusalFallbackHandler` and JSON escaping**

`BetaRefusalFallbackHandler` is a helper in the Anthropic C# SDK that rewrites request bodies for refusal fallback requests. In version 13.19.0 (2026-12-09), the bodies it rewrites stopped escaping `+`, `<`, `>`, `&`, `'`, backticks and most non-ASCII text as `\uXXXX`. The meaning of the JSON did not change. The purpose was to allocate less memory for refusal fallback requests that carry large images and PDFs.